The 5-minute cache is the default lifetime in Claude prompt caching, the feature that stores a prompt prefix marked with `cache_control` so later requests can reuse it. It keeps refreshing at no additional charge while a prompt is in regular use. A system prompt sent more often than every 5 minutes should therefore stay on the 5-minute cache and not move to the 1-hour cache, which comes at additional cost.